**Architecture decision record: keep credentials out of the TypeScript constructor**

**Context.** Our TypeScript worker calls Claude Models on Google Cloud (Anthropic managed). Some environments authenticate with a service account key file, and others will use service account impersonation or Workload Identity Federation. We want one build for all of them.

**Options.** The SDK client checks three places in order and stops at the first credential it finds:

1. a token provider passed at creation (`bearerTokenProvider` in TypeScript),
2. a Google credentials object passed at creation (`googleAuth` in TypeScript),
3. Application Default Credentials (ADC).

**Decision.** We pass neither explicit option, so the client falls back to ADC.

**Reasons.** The client works with any credential source that ADC supports. Workload Identity Federation and service account impersonation are among them, and each is configured as it would be for any Google Cloud API. Where a key file is in use, `GOOGLE_APPLICATION_CREDENTIALS` is set to the file's path. That variable belongs to ADC, and the client defines no credential variable of its own.

The credentials object would also be a poor shared pattern. It is `credentials` in Python, `.googleCredentials()` in Java, `googleCredentials` in PHP, `google_credentials` in Ruby, `GoogleCloudClientOptions.GoogleCredential` in C# and `.auth(credentials)` in Rust, but the Go SDK lacks the option, and a Go port of the worker is planned.

**Consequences.** Reviewers must watch for either explicit option entering the constructor. A `googleAuth` object would take priority over ADC in every environment. If both `googleAuth` and `bearerTokenProvider` were passed, the token provider would be used, since it is checked first.